# Questions about rules you didn't write in Claude Code

**Why does my commit have a `Co-Authored-By` trailer that I never asked for?**

The rule may have come from a system reminder, which is context that Claude Code places in the conversation next to your own messages. The commit and pull request attribution lines are one of the things it adds.

**What else does Claude Code add by itself?**

Besides the attribution lines, it adds three things: your CLAUDE.md files (the markdown files of persistent project instructions), the instructions of your output style, and a note when a file that Claude edited earlier has since changed on disk.

**How do I change or remove the attribution lines?**

Set the `attribution` setting. It covers both changing the lines and removing them.

**Can I drop the built-in git guidance as well?**

Yes, through a different setting. Setting `includeGitInstructions` to `false` removes Claude Code's built-in commit and pull request instructions. Use `attribution` when the lines themselves are the concern, and `includeGitInstructions` when you want the built-in instructions gone.

**What is Claude working from besides my prompts?**

Claude's context window holds the conversation history, file contents, command outputs, CLAUDE.md, auto memory (learnings Claude saves automatically), loaded skills, and system instructions. Your typed messages are only one part of it, and the window fills as you work.

**How do I see what is taking up that room?**

Run this command in the session:

```text
/context
```

It shows what is using space in the context window.